**We downloaded self-hosted Claude Managed Agents a while back and have it running. I wanted to try the Docker Compose quickstart, but our archive has no `compose` directory. Corrupt download?**

The missing directory points to age: an archive without `compose` contains an earlier release, and the quickstart's commands don't match that release. Your Anthropic account team is who you ask for the current one.

Because you already have a running deployment, there's a second step if you want it on the current release too. Follow the guide called "Upgrade self-hosted Claude Managed Agents" to move that deployment forward.